`is_error` is the field of a `tool_result` block that marks a tool call as failed. When a call to the Claude API's bash tool or text editor tool ends in an error, the application sends back a result with this field set to `true` and the error text in `content`:

```json
{"type": "tool_result", "tool_use_id": "...", "content": "<error text>", "is_error": true}
```

Returning the failure in this form lets Claude recover.